Translating source files into every locale a project targets involves several steps: uploading the files, queuing the translations, watching their progress, then downloading or reviewing the results. Claude can carry out each of these steps from a conversation, and it can also translate text immediately when no file upload is involved. These abilities come from the connector for General Translation, the AI localization platform, which is listed on the Claude marketplace.